Rafael, an Admin at a consultancy, wants staff feedback on Claude but has no idea what to ask. Claude's surveys feature (beta for Enterprise plans, unavailable during the beta to organizations using customer-managed encryption keys) includes four questions by default:

- The most valuable thing the user has done with Claude recently, and how they could tell the outcome was better than without Claude (text)
- What, if anything, Claude changed about the time that work took (multi-select)
- One way of using Claude that a teammate should copy, described so they could start tomorrow (text)
- What would break or slow down first if the team lost access to Claude tomorrow (text)

Rafael sees them at the review step after clicking "New survey" in Analytics > Surveys. He can add or remove questions before the survey goes live.